Rather than rely on the bundled installer, a developer at a weather-data company writes a deployment job that registers the signing authority for the link between Claude and the forecast tools. She has a setup token and wants to know what else the request must carry.

The relevant interface is Anthropic's tunnel certificate API, which is in beta. The setup component of a Claude Enterprise MCP tunnel stack adds its certificate authority (CA) through this API. Your own code that calls it with a setup token must send this required header:

```
anthropic-beta: mcp-tunnels-2026-06-22
```

Her job should attach that header to each call. The setup token, created in claude.ai by an Owner or Primary Owner, works for one tunnel and lasts 1 or 7 days, so the job has to run inside that window.